**Claude Desktop 2.42304.0 and sandbox network access**

Claude Desktop 2.42304.0 is the minimum version for network access in the advanced file analysis sandbox, the isolated VM where Claude runs code during Chat in Claude Desktop on third-party (3P). Once a device updates to it or later from an older version, sandbox commands can reach the hosts in `allowedEgressHosts` without any configuration change. Existing conversations gain the access as well. By default these commands run without an approval prompt and can upload readable data to a listed host.